**Organization settings > Artifacts: controls for artifact apps (beta)**

Organization settings > Artifacts is where admins on Claude Team and Enterprise plans control whether artifacts can be installed as apps, a feature in beta. It holds three settings for this: Install as app, App permissions, and Full access to the computer. When these settings don't appear on the page, the beta hasn't reached the organization yet. A change to any of them takes up to about an hour to apply.